**Q: What result does a Security posture control get if nobody has vouched for it, or the sign-off expired?**

That depends on the kind of control. Security posture, a page in claude.ai Organization settings, calls a person's recorded sign-off an attestation. With none in effect, an automatic control such as `sso_enabled` follows its check, which compares the current value with Anthropic's recommended value. It is Passed if the value meets the recommendation and Failed if it does not.

A manual control such as `oauth_conditional_access` has no check to fall back on, because Anthropic cannot read the setting. Its result is Not attested, which the Compliance API writes as `not_attested`. This is a separate result from `failed`, so keep the two apart when you read results.